Two co-founders of a wedding planning assistant built on the Claude API disagree about asking for a log of Anthropic staff viewing their prompts. One worries that signing up gives reviewers new permission to look. The other hopes that it will stop them from looking.

Both expectations are wrong. Access Transparency, available to eligible customers, records access and neither grants nor restricts it. Once it is enabled, each human view of covered content writes an `anthropic_access` event to the Compliance API Activity Feed. The purposes for which Anthropic personnel may access content are governed by the company's agreement with Anthropic and by Anthropic's Usage Policies, and they are the same with the feature on or off.

Those two documents are what the founders should read to learn what access is permitted. They should also know that Access Transparency can't be turned off in the Claude Console or through the API.